Claude Code can take its configuration from the Enterprise Admin Console, in a beta announced on November 20, 2026. Developers sign in to their organization from Claude Code, either in the terminal or in VS Code, once an admin has turned that sign-in on. Claude Code then applies the settings from the console as managed settings.